**Parallel tool use when some tools are async**

In the Claude Messages API, parallel tool use means that a single response calls several tools. The calls don't all have to be of the same kind, because some of them can go to async tools. An async tool is one whose call the application first answers with a running result, sending the final output later as a late result. On models that support async tools, a loop that calls the Messages API directly must therefore cope with a response in which only some of the called tools are async. The SDK's tool runner can't do this job, since it doesn't support async tools.